**Scope names in the Zoom Video SDK API**

Scope names in the Zoom Video SDK API are defined per operation and frequently use granular scope names, according to the Video SDK reference in the partner-built Zoom plugin for Claude. The reference's endpoint tables give method, path, summary and operation ID, without scopes. It tells developers to check the Zoom API Hub page for the operation to get the exact scopes before implementation.